**Q: Our admin turned skills off in claude.ai, and now adding our own organization's plugin to a Claude Tag Bundle fails. Are those related?**

Yes. One condition for adding a plugin through the Claude Tag API (beta, Claude Enterprise only) is that your organization hasn't turned skills off in claude.ai. While skills are off, Update Bundle Plugins returns `400` with `plugin_not_available` for an added plugin such as yours and stores nothing from the request.

Plugins that Anthropic publishes for Claude Tag are exempt from the skills condition, so that setting doesn't block them. Plugins the Bundle already holds aren't checked either, because the API checks only the ones being added.